**Handover memo: the conversation store**

You now own the module that saves and trims `messages` for our Claude Messages API agent. The agent uses async tools: calls that keep running and can report back through a late result, which we append to the end of `messages`. Here is what the trimming code has to respect.

We compact with the `compact_20260112` edit, which is compaction at a token threshold and is a different thing from the `compaction` parameter. The usual freedom to discard everything ahead of a `compaction` block has an exception. When an async call was still running at the block, retain those earlier messages so the call can go on accepting results, and don't treat the call's completion as permission to delete them.

Preserved thinking checks the conversation's prefix, so treat stored results as read-only. The check can fail if you rewrite a result that precedes a response containing a thinking block. After a compaction summary, it can also fail if you remove or modify a call that was running at that point, or the call's latest result before it. The consequence of a failed check varies by model.

Two orderings can cost us prompt cache. If Claude's response was empty, or we left a response out, a following late result can invalidate the cache starting at the previous result. If a response ended at a `compaction` block, a late result directly after it can invalidate from the call's latest result before the block.

Don't expect context editing to shrink async history. `clear_tool_uses_20250919` skips async calls and all their results, finished or not. Their bulk can hold the prompt over an `input_tokens` trigger (the default type), so each new ordinary result can clear an older one and break the cache again. We set `clear_at_least` to clear in bigger batches.